**Worked example: one announcement, three social platforms**

A marketer wants social posts about an upcoming webinar and asks the draft-content skill, part of the marketing plugin in Anthropic's anthropics/knowledge-work-plugins repository, for "a social post about our webinar."

That request gives a content type and a topic, two of the six inputs the skill requires. Claude is instructed to ask for missing inputs before proceeding, so the questions here cover the target audience (role, industry, seniority, pain points), 2-4 key messages, tone and length. Tone can be skipped if a brand voice is configured. Length may be a word count or a format constraint, for example "280 characters" or "3 paragraphs". A social media post also needs a named platform, chosen from LinkedIn, Twitter/X, Instagram and Facebook.

Suppose the marketer asks for versions on three of them. Every version shares the skill's general requirements for social posts: a format and length appropriate to the platform, a hook in the first line, 3-5 relevant hashtag suggestions, a call to action or engagement prompt, and emoji use suited to the brand and platform.

The versions then diverge:

- **LinkedIn.** The webinar gets professional framing, and paragraph breaks keep the post readable.
- **Twitter/X.** The message is concise and punchy, and it stays within the character limit.
- **Instagram.** The language is visual-first and story-driven, and the post includes a hashtag block.

Facebook is a listed platform but has no platform-specific line of its own in the skill, so a Facebook version would follow the general requirements.